**Chat upload limits in Claude**

Chat uploads in Claude have a size limit of 500MB per file and a count limit of up to 20 files per chat. The size limit has an exception for Enterprise: if your Enterprise organization checks file uploads, your per-file limit may be 30MB or lower. These figures apply to files attached in a chat, while project files have limits of their own.